**Q: We ship on mobile, desktop and a game engine. Does the Zoom plugin cover Video SDK environment variables for particular platforms, or only a generic list?**

It points to platform-specific versions as well. The general Video SDK environment variable reference in the Zoom plugin for Claude, under `partner-built/zoom-plugin` in Anthropic's knowledge-work-plugins repository, ends its notes with links to four variants: Android env vars, iOS env vars, macOS env vars and Unity env vars. The general page itself holds the standard `.env` keys, such as `ZOOM_VIDEO_SDK_KEY` and `VIDEO_SDK_TOKEN_ENDPOINT`, plus the runtime-only token values. For a build that targets Android, iOS, macOS or Unity, the matching variant is the page it directs you to.